Insider MCP handles every request in the same way, according to the Insider One listing in the Claude marketplace. The listing states that "All requests are permission-based, transparent, and executed through predefined APIs." It says that this approach ensures security, control and scalability as capabilities expand over time. The statement is the listing's own description of how the plugin works.